**Got a `503` with a `retry-after` header but an HTML body while refreshing a customer's token. Sleep and resend?**

Don't sleep on that one. For a Linked billing refresh (Claude Platform OAuth, beta), a `503` counts as a refusal that revoked nothing only when it carries both marks: a `retry-after` header and `"type": "error"` at the top level of the body. Yours has just the header, so handle it as any other `5xx`. The refresh might have worked, and the token is sent once more right away.

With a true `503` refusal or a `429` from `auth.claude.com`, wait at least as long as `retry-after` says, then send the refresh token again. When a `429` comes without that header, back off before resending.